A genealogy site uses Claude to transcribe old parish records. While one engineer tunes the prompt over several days, a colleague keeps committing to the same repository, including the code that scores transcriptions. The engineer worries that a score change could come from the scorer and go unnoticed.

The `/claude-api hillclimb` workflow has a gate for this. At setup the user names the harness paths: the runner script, the grader, and any file that the eval command executes. They are recorded as repo-relative paths in `_state.json.harness_paths`. If any listed file has changed since the user last ran the runner with `--approve-harness`, the runner refuses to start.

The gate has a limit. It detects changes only in the files that it digests, so the list needs every executed file, and the session allowlist for the runner command is the boundary itself.